# Bug report: Activity Feed sync ends early for a single-organization key

**Observed.** In this illustrative case, a sync job reads the Compliance API Activity Feed with a key restricted to one organization. It stops after a short page and misses later activities.

**Faulty logic (pseudocode).**

```text
stop when the page holds fewer than limit activities
```

**Corrected logic (pseudocode).**

```text
stop only when has_more is false
```

**Explanation.** A page can hold fewer than `limit` activities while more remain, so `has_more` is the signal to follow.

**New data to expect.** On December 8, 2026, Compliance API keys restricted to one organization began to return sign-ins, sign-outs and changes to the parent organization's security settings. The change reached parent organizations gradually, and keys for the parent organization returned the same activities as before. On December 9, 2026, the feed also began to show Microsoft Purview sensitivity labels (MIP labels) for files that members upload to a chat or project, in beta for Claude Enterprise organizations. For files in chats, the file metadata and chat messages endpoints can return the labels too.

**Ruled out.** A reviewer suspected Centralized Management, which left beta on December 8, 2026. Its key rules concern Admin API keys: those created at admin.claude.com span all organizations of an enrolled parent that includes a Claude Enterprise organization, new ones from claude.ai and the Claude Console cover one organization, and existing keys kept their access. Another reviewer raised Security center, which left beta for Claude Enterprise organizations on December 9, 2026. The early stop came from the paging condition alone.